**Q: Do cost, speed and accuracy all scale together as you go from Opus 5.5 to Sonnet 5.5 to Haiku 5.5?**

Only cost did in the Claude Cookbook latency eval on the Claude API (November 2, 2026). At medium effort with adaptive thinking, cost per task fell steadily with model size: $0.0377 on Opus 5.5, $0.0184 on Sonnet 5.5 (about 2x cheaper), and $0.0023 on Haiku 5.5 (about 16x cheaper).

Accuracy and latency didn't line up that way. Haiku 5.5 scored 96.0%, above Sonnet 5.5's 94.4% and below Opus 5.5's 98.4%. Sonnet 5.5 had the shortest median task time at 3.5s, against 4.0s for Haiku 5.5 and 6.2s for Opus 5.5. At the 90th percentile, Haiku 5.5 took 12.2s, Opus 5.5 11.8s and Sonnet 5.5 8.1s.